The Compliance page of the Claude Console, at `platform.claude.com/data-controls/compliance`, holds the **Compliance API** toggle that you should verify while setting up Enterprise Frontier Safeguards (EFS, beta) on Claude Platform on AWS. Open it in a separate browser tab, because setup requires you to remain on the Data retention page until you save. The API must be on before the workspace receives requests, and it should stay on. Any request sent while it is off might lack a Transcript, the record Anthropic sends to your bucket for your team, and enabling the API later might not produce one.